A procurement manager at an insurance software vendor buys developer tools through AWS Marketplace and wants Claude Code purchased the same way. The engineering lead adds a request of his own: the team wants Claude API features.

Claude Platform on AWS is the Claude Code deployment option best for that pairing of AWS Marketplace billing with Claude API features. Charges are pay-as-you-go through AWS Marketplace, and cost tracking happens in AWS Cost Explorer. It runs in multiple AWS regions, and developers authenticate with an API key or AWS credentials. IAM policies and CloudTrail are its enterprise features.

It is a separate option from Amazon Bedrock, which is best for AWS-native deployments and is billed pay-as-you-go through AWS. The two share authentication methods, cost tracking and enterprise features, and neither includes Claude on the web.